A month with several payroll runs needs more than one input when QuickBooks Payroll is the connected system in Anthropic's Small Business plugin. The earlier runs are found in the payroll summary export, because the tool that the month-end-prep skill calls gives back only the latest run and its totals. Field names should be confirmed ahead of the first close. The tool is:

```
qbo_payroll_get_company_last_payroll_run
```